Six of the tools in one Claude marketplace music plugin form a detail group, marked by the shared `detail_get_` start of their names. Two carry "artist" in the name: `detail_get_artist_songs` and `detail_get_artist_albums`. Two carry "content": `detail_get_content` and `detail_get_content_detail_url`. The remaining pair is `detail_get_playlist_songs` and `detail_get_musicstory`. All six belong to Melon, the plugin for browsing Melon charts and personalized music picks in Claude.